Hannah does bookkeeping for several small restaurants. Her data arrives as spreadsheet exports, and for one client she runs database queries by hand. Nothing she uses is hooked up to Claude, and she assumes that rules out Anthropic's analysis tooling.

It does not. The Data Analyst plugin from Anthropic's anthropics/knowledge-work-plugins repository can be used without a data warehouse connection, though its README says a connection gives the best experience. Hannah has two routes. She can paste SQL results or upload CSV or Excel files, and Claude uses them for analysis and visualization. Or she can have Claude write SQL queries, run them manually herself, and then provide the results for Claude to analyze. The first route suits her spreadsheet exports, and the second suits the client whose database she queries by hand.